**The stream-status badge in the MCP Inspector**

The stream-status badge sits in the header of the MCP Inspector's Subscriptions section on modern-era connections (MCP revision 2026-07-28). It exists because a modern resource subscription is a long-lived stream, not a session flag. The badge starts at `Connecting...` and advances to `Listening`. When the stream drops, it reads `Reconnecting...` for as long as the Inspector is re-sending `subscriptions/listen`, the request that opens the subscription. `Stream ended` appears after the stream has closed for good.